A volunteer named Devesh has inherited the sign-up tool for a community garden from someone who moved away. It works, more or less, but he can't tell what each part does or whether it still serves the reason it was built. He wants suggestions for improving it without being pushed into a larger project.

Does It Make Sense?, an Anthropic verified plugin in the Claude marketplace by Lex from SigmaStudioz, is described as doing this kind of review. According to its listing, the plugin does three things. It explains an existing build. It traces the build's actual behavior back to the end goal. It then recommends refinements that are backed by evidence and stay within scope. For Devesh, those three steps match his three concerns: understanding the tool, checking it against its purpose, and keeping changes bounded.